In Subframe, a UI design plugin in the Claude marketplace, the design system serves as a single source of truth. The design system is the set of components and design tokens that a user builds. New screens are designed with those same components and tokens, and when a component or token changes, every screen updates.